**Organizations that keep live artifacts in Claude Cowork**

Live artifacts, the earlier artifact type in Claude Cowork, remain in use for some organizations even though Cowork now makes standard artifacts, the same kind found elsewhere in Claude. Anthropic's claude.com changelog names three cases: organizations with customer-managed encryption keys, organizations with zero data retention, and organizations with a HIPAA-ready configuration. Any one of the three means that the organization keeps using live artifacts.